**Amazon Bedrock and Claude: no message storage**

Amazon Bedrock and Claude do not store any messages. A message you send is not kept, and neither is the response that comes back. Every API call is completely independent of the calls before it. If one request asks "What's 1+1?" and a later request asks a follow-up, the later request has no access to the first question or its answer unless your code sends them again.